A support lead keeps getting tickets that say only "the device test failed." She asks her developer whether the page can report where it stopped.

The Zoom plugin's Diagnostic Page Pattern example, found in its probe-sdk skill in Anthropic's knowledge-work-plugins repository, does this for its first two steps. With `prober` as an instance of the Zoom Probe SDK's `Prober` class, it asks for audio and video permission, then lists devices, checking each result for an `error` property:

```javascript
const permission = await prober.requestMediaDevicePermission({ audio: true, video: true });
if (permission.error) return { ok: false, stage: "permission", error: permission.error };

const devices = await prober.requestMediaDevices();
if (devices.error) return { ok: false, stage: "devices", error: devices.error };
```

Because each early return carries a `stage` value, the page can tell a permission failure from a failure to list devices.